A network-monitoring agent written in C# has Claude call a ping tool and a log tool dozens of times per incident. Old tool output piles up in the conversation, so the developer wrote a loop that deletes it by hand.

Context editing on Claude Platform can replace that loop. It is a beta feature, so the Anthropic C# SDK uses `client.Beta.Messages.*` and types from `Anthropic.Models.Beta.Messages`. The edit that clears tool uses is `BetaClearToolUses20250919Edit`:

```csharp
Betas = ["context-management-2025-06-27"],
ContextManagement = new BetaContextManagementConfig
{
    Edits = [new BetaClearToolUses20250919Edit
    {
        Trigger = new BetaInputTokensTrigger(30000),
        Keep = new BetaToolUsesKeep(3),
        ClearAtLeast = new BetaInputTokensClearAtLeast(5000)
    }]
},
```

Here the trigger is 30000 input tokens, three tool uses are kept, and at least 5000 input tokens are cleared. `Trigger`, `Keep` and `ClearAtLeast` are all optional, and the agent can leave out any of them.